**Support reply: "Our review queue stalls, and some results return 400"**

Thanks for the details on your Claude Managed Agents (beta) client. You enabled async tools, so the agent keeps working while calls are open, and you gather calls into groups of five before a reviewer sees them. Three things need to change.

First, the stall. The server can hold back a call until you've answered others, so a fifth call may not come while four sit unanswered. Respond to each call on its own.

Second, the 400 errors. Your client sends two kinds of answers:

- `user.tool_confirmation` carries the decision for an `agent.tool_use`, `agent.mcp_tool_use` or `agent.custom_tool_use` event whose `evaluated_permission` is `ask`.
- `user.custom_tool_result` goes out when the tool for an allowed `agent.custom_tool_use` call completes.

These can be sent in any order and while the session is `running`, with one exception, which is the case you hit. When a custom tool call needs confirmation, the confirmation has to precede the result, or the request fails with a 400.

Third, your note says that the queue "freezes the agent until a person looks." It doesn't. A pending approval holds back that one call, and the rest of the agent's work proceeds. Anything that depends on the agent being paused during review needs rethinking.

While you revise the handler, keep it reading the event stream during reviews and tool runs, so that new calls are seen as they arrive. Also confirm that it covers each custom tool defined on the agent and every call that can come through as `ask`.